`ArchiveAgent` has no `Delete` counterpart on Claude Platform on AWS, since agents support archiving only and cannot be hard deleted. It is one of three IAM actions that write under `/v1/agents`:

```text
CreateAgent   POST /v1/agents
UpdateAgent   POST /v1/agents/{id}
ArchiveAgent  POST /v1/agents/{id}/archive
```

A policy denying `aws-external-anthropic:Delete*` does not block `ArchiveAgent`. To shut every write route under `/v1/agents`, the policy has to deny all three actions in the list.